A language-learning startup serves its practice chat from a TypeScript backend. The app has long depended on a pre-1.0 release of Anthropic's client library, and the lead developer now wants conversations to run on the API revision dated October 2026.

The move to make is upgrading `@anthropic-ai/sdk` to version 1.0.0. That release is the first TypeScript SDK version to use Claude API version `2026-10-21`. Because an Anthropic SDK's requests follow the API version current at the release of its major version, the package upgrade performs the switch.

The developer should check the dependency list for `@anthropic-ai/bedrock-sdk`, `@anthropic-ai/vertex-sdk`, `@anthropic-ai/foundry-sdk`, `@anthropic-ai/aws-sdk`, or `@anthropic-ai/google-cloud-sdk`, since any of them in use moves to v1 in the same upgrade. After that come fixes for the breaking changes and for the new SDK version, a test run against `2026-10-21`, and one release containing both the upgrade and the fixes.